# Test plan: evaluating a fast mode assistant on Claude Fable 5.2

**Scope.** The assistant runs on Claude Opus 5 with `speed: "fast"`, both in Messages API requests on the Claude API and in a Claude Managed Agents agent.

**Setup**

```python
model = "claude-opus-5"  # Before
model = "claude-fable-5-2"  # After
```

- *Messages API path:* `speed: "fast"` may remain only when fast mode is available for the destination model. Claude Fable 5.2 supports it here. The `fast-mode-2026-02-01` beta header, used for Claude Opus 5's research preview, is unnecessary, though leaving it in breaks nothing.
- *Claude Managed Agents path:* take `speed: "fast"` out.

**Test data.** Stored multi-turn Claude Fable 5.2 conversations must be replayed from the account that generated them or from a linked account. Under any other account the API drops their thinking blocks, so the replay would lack the original reasoning.

**Measurements**

1. Run our own evals again across effort levels. Claude Fable 5.2 supports all five and defaults to `high`.
2. Record fresh latency figures.
3. Recompute cost. Fast mode on Claude Fable 5.2 is $16 USD per million input tokens and $80 USD per million output tokens, against $10 USD and $50 USD for Claude Opus 5 in fast mode.
4. Read through inherited system prompts, skills and other instructions, since they were designed for an earlier model.

**Gate before production.** Look up the rate limits for Claude Fable 5.2. They are independent of Claude Opus 5's and allow fewer tokens at each tier, so headroom observed on Claude Opus 5 does not carry over.